The `group_type` name has two fates on version `2026-10-21` of Anthropic's Admin API. As a query parameter for rate limits it is unchanged, as in this Python SDK accessor form:

```python
client.beta.organization.rate_limits.list(model=..., group_type=...)
```

As a response field it has been dropped silently. Lists of organization and workspace rate limits, and the response to setting a workspace's limits, carry the value nested one level down, at `group.type`.